On Linux, the command that installs the clangd language server depends on the distribution. An Arch Linux user runs `sudo pacman -S clang`. Fedora calls for `sudo dnf install clang-tools-extra`, while Ubuntu and Debian share `sudo apt install clangd`. These are the package-manager commands listed in the README of clangd-lsp, the plugin that supplies C/C++ code intelligence, diagnostics and formatting to Claude Code through clangd.